# Design note: spend limits make the Claude apps gateway's database worth protecting

**Context.** We are turning on spend limits in the Claude apps gateway. The caps and the running totals all live in the gateway's PostgreSQL database, which affects backups, retention, and connection sizing.

**Where the data sits.**

| Table | What it holds | How long |
| - | - | - |
| `spend_limits` | Configured spend caps and pooled budgets | Until deleted via the API |
| `spend` | Period-to-date spend counters per principal (tracked identity), in cents | `admin.spend_retention_months`, default 13 |
| `pooled_spend` | Each group's monthly spend against its pooled budget, in cents; exists from gateway v2.1.316 | `admin.spend_retention_months`, default 13 |
| `admin_audit` | Trail of Admin API mutations | `admin.audit_retention_days`, default 365 |

Anyone reading `spend` or `pooled_spend` should remember that the values are cents. The caps in `spend_limits` have no retention window, so a cap stays until someone removes it through the API.

**Decision 1: schedule regular backups.** Losing the database means losing both spend tracking and the caps. A deployment that uses spend limits should back it up regularly.

**Decision 2: don't starve the connection pool.** When the replicas together need more connections than the database has left, there are three remedies. We can raise the database's `max_connections`, we can run fewer replicas or start fewer extras in a rolling update, or we can lower `store.max_connections`, the per-replica pool size. With spend limits on, the pool must stay large enough for each replica's load. A pool that is too small can make spend checks time out while waiting for a connection, which shows up in the gateway log as:

```
spend check failed: spend precheck timed out
```

We will try the first two remedies before shrinking the pool, and watch for that message after any change.